After an afternoon of debugging a memory leak with Claude Code, Tobias wants to pick the work up in a different terminal with everything intact: the whole discussion and all the context Claude has gathered. He knows that sessions can write to one another, and he assumes that sending something across will carry it all along.

It won't. In Claude Code's cross-session messaging, a message is a piece of text that one Claude writes to another. It never contains the sender's conversation history, and it never contains files. Messaging would suit Tobias if he only wanted another session to learn the finding, such as which cache was leaking. To move an entire conversation or its context, he should resume the session instead of messaging.